**Running `--web` on a headless server and browsing from my laptop**

*The `ant` CLI lives on a box with no browser. Can I start `ant beta:sessions connect` with `--web` there and point my laptop at it? And would the page hold my credentials?*

The laptop can't connect that way. With `--web`, the CLI (1.32.0 or later) serves the Claude Console's session viewer from a local server on `127.0.0.1`, which accepts no connections from other machines and runs until you press Ctrl+C. On a machine without a browser, leave off `--web` and follow the Claude Managed Agents session in the terminal view.

As for credentials, they never leave the CLI. The viewer page sends requests only to the local `ant` process, and that process makes the API requests.